**Q: I've filled in my table of peer multiples. I just take the simple average of each column and move on, right?**

Not quite. The initiating-coverage skill's valuation reference, in Anthropic's anthropics/financial-services repository, advises four adjustments when selecting multiples from a comparable company table:

- Remove outliers, typically those more than 2 standard deviations away.
- Consider the median instead of the mean, because outliers affect the median less.
- Weight the multiples if some comparable companies are more comparable than others.
- Adjust for differences in growth, margins and risk.

The illustrative comparable company table in that reference ends with a median row.